**Q: A colleague asked me to approve the Claude app in our Slack workspace so she can set up Claude Tag. I'm just the Slack admin and I've never signed up for Claude. Do I have to create an account first?**

No. Approving the Claude app install as a Slack admin doesn't require a Claude account. Your part happens in Slack: you approve the install, then run the connect step to get a pairing code and hand it to your colleague. Everything else in the Claude Tag setup takes place on her side, in the Claude console, so you have no reason to sign in there.